An outside patent litigator preparing a case for a textile client asks what details he should have ready, and whether all twenty claims in the patent will end up in the table. Patent-mode intake in the `/claim-chart` skill, from Anthropic's claude-for-legal repository, collects three things.

First come the patent number and the asserted claims, sorted into independent and dependent. Unasserted claims are not charted unless the user asks, so if he asserts four claims, only those four appear by default.

Second is the priority date. It matters because it establishes the §102 bar and the effective filing date for the AIA or pre-AIA regime.

Third are existing constructions of the claim terms: a Markman order, stipulated constructions, or constructions proposed in briefing.